A Python function signature already states which inputs a tool takes, and a Zod schema does the same in TypeScript. Java can express it with an annotated class, Go with `jsonschema` struct tags, and Ruby with a subclass of `BaseTool`. The Claude SDKs can turn each of these language constructs into the tool schema that the Claude API needs, with no separate JSON to maintain by hand. The feature that performs this automatic generation is the Tool Runner, which is in beta.